**How is BrowseComp scored in the cookbook? F1 again?**

Not F1. The Claude Cookbook's Python agentic search harness grades BrowseComp with a model acting as judge that returns one letter: A for correct, B for incorrect, C for abstain. Accuracy is the fraction of verdicts that are "A".

```python
from utils.agentic_search import grade_browsecomp

bc_grade = grade_browsecomp(client, GRADER_MODEL, SAMPLE_QUESTIONS[0], result["text"])
print(bc_grade)
```

Here `client` is the Anthropic client, `GRADER_MODEL` is the fixed judge (`"claude-opus-4-6"` in the notebook), the third argument is the question, and `result["text"]` is the agent's final response. The function returns a dictionary with `example_id`, `extracted_answer`, `grader_letter` and `accuracy`. On the notebook's first demo question, it returned `'grader_letter': 'A'` and `'accuracy': 1.0`.